A graduate student in tumor biology looks at an ordinary H&E slide and wishes he could see several protein markers laid over the same tissue, each in its own channel, the way a multiplex immunofluorescence experiment would show them. His project only produced routine stains.

Lattice, the first capability available through the Strand AI connector for Claude, addresses this. It takes routine H&E histology slides and predicts spatially resolved protein-marker channels, meaning each marker is mapped to locations in the tissue. Strand AI calls the output virtual multiplex immunofluorescence, since the channels are predicted by a model rather than produced by staining. In Claude, the student can browse the available markers, upload a de-identified whole-slide image and run an inference job. Lattice results through this connector are for research use only and are not meant for clinical or diagnostic procedures.